Lena designs enclosures for lab equipment. Much of what lands on her desk is visual: a supplier's performance chart, a wiring diagram, a 3D design a colleague wants reviewed. She asks which Claude model is meant to handle material like that well.

Claude Opus 5.6 is the one to try. Anthropic says Opus 5.6 is better at understanding charts, diagrams, and 3D designs, a claim it made when releasing the model as the successor to Claude Opus 5.5. Anthropic attached this improvement to Opus 5.6 specifically and listed it alongside the model's ability to work for hours on complex jobs with little steering. Lena can use Opus 5.6 in the Claude apps if she has a paid plan.